A people-operations specialist suspects that a long-serving recruiter, paid as a contractor, was labeled wrongly. She wants to know who in the company should take the question on.

The worker-classification skill, part of the employment-legal plugin in Anthropic's claude-for-legal GitHub repository, treats an existing engagement as out of scope but says where the work belongs. In its words, analyzing one retroactively "should be privileged, led by an attorney, and likely coupled with outside-counsel review given the dollar and enforcement exposure." It also says the analysis is coupled with a remediation plan.

Its recommended next step is to escalate according to the escalation table in the plugin's configuration file, `~/.claude/plugins/config/claude-for-legal/employment-legal/CLAUDE.md`. The skill notes that retroactive classification typically routes to the GC (general counsel) plus outside employment counsel, so that is the likely destination for the specialist's question.